**Service account (Claude API)**

A service account in the Claude API is a named non-human identity within the caller's organization. It is a pure identity, made up of a name plus an organization. Authorization does not live on the service account itself but on whatever references it, namely federation rules. The API represents it as a `ServiceAccount` object, and `ci-deploy-bot` is an example of a name that one can have.